A genealogy service shows "Your family report is ready" whenever the session stops and no batch is outstanding. One customer opens a report that has no conclusions, and the logs show the last stop reason was `retries_exhausted`.

In Claude Managed Agents (beta), a `session.status_idle` with `retries_exhausted` means the agent gave up on an error. The service's agent uses dynamic workflows, where each batch is a workflow run and the server sends the agent an ending notice once a run ends. A `retries_exhausted` idle can come before the agent read that notice or after, and the idle doesn't say which. For that reason it is never counted as the work being done, even with no run open.

The ready message belongs on the first idle with `stop_reason` `end_turn` and no open run, provided the service's own request, such as an interrupt, didn't cause it.